Can one new admin key cover every organization under a parent organization? Yes, but only when the parent includes a Claude Enterprise organization and is enrolled in Centralized Management. Without both, the program needs one key per organization. The requirement concerns newly created keys. An existing key from claude.ai or the Claude Console that already spans all the organizations doesn't lose that reach.